Telling Anthropic's use of your encryption key apart from anyone else's comes down to two values in AWS CloudTrail. For a customer-managed key attached to an Enterprise Frontier Safeguards workspace (beta, Claude Platform), Anthropic's identity has the account ID `915198916910` and a principal ID whose last part is `:anthropic-cmek`. A call from outside your team that lacks these values should go to your Anthropic account team. The fields that carry them are `userIdentity.accountId` and `userIdentity.principalId`.